# On-call card: wait, act, or escalate

Each line below is something that you might see in the Claude Console, or hear from a customer, about a Linked billing app. Linked billing belongs to Claude Platform OAuth, a beta service. The domain and review rows don't apply to organizations with invoiced billing, which prove no domain and skip review.

| Signal | Meaning | Response |
| --- | --- | --- |
| A domain reads **Not proven** after **Check** | The DNS change hasn't taken effect, which can take up to 48 hours | Wait. Close the dialog box, then publish again or redo the same edit later |
| **Check** reports an expired record | 30 days have passed since the Console first displayed it | Act. Click **Get a new record** and add it to DNS |
| The status reads **Not approved** | Anthropic declined the app or a change | Escalate. Ask Anthropic support for another review |
| A customer finds the monthly spend limit field blank | The app is live, so a cap is optional | None needed |

**On waiting:** a retry doesn't waste your DNS work, because the Console reissues the same record until it expires.

**On escalating:** further edits won't start a review, and the Console won't let you publish again. If the rejected item was a change to a live app, the change isn't rolled back. It remains in effect while new connections stay restricted to test users, who must set a spend cap of $50 USD or less.

**On the blank field:** the spend cap limits what the app can bill that customer each month. A live app leaves the amount empty and sets no practical maximum, whereas an app awaiting approval holds it to $50 USD.